Everything compiled, yet the aquarium's exhibit-caption generator threw an exception about its JSON library once it ran. A teammate had forced a different Jackson version in the Maven config the day before, and someone proposed silencing the error.

That exception comes from the Anthropic Java SDK, which inspects the Jackson version at runtime and throws when it detects an incompatible one. Overriding the default of 2.19.4 in Maven or Gradle is one way to trigger it. The compatible range is 2.13.4 or higher, so the forced version is the first thing to inspect.

An off switch exists for a developer who is certain the version is compatible: `checkJacksonVersionCompatibility`, on `AnthropicOkHttpClient` or `AnthropicOkHttpClientAsync`. With the check disabled, there is no guarantee that the SDK works correctly.